To decide whether a draft is finished, a brewery's recipe archive tool checks if the text ends with a period and asks for more when it doesn't. The guess fails in both directions.

Resumable Messages, in beta on the Claude API (header `resumption-2026-10-08`, field `"resumption": {"type": "enabled"}`), provide an exact signal. Keep going while `stop_details.resumption` has the type `available`. Every round has three steps. First, add the response's `content` to the turn's single `assistant` message at the end of `messages`, or leave `messages` alone if no block of the turn is complete. Second, set `resumption.token` to that response's token. Third, send the request again, changing only the fields that can change.

Stop when `stop_details` has no `available` token, then check `stop_reason`. At stops such as `end_turn` or `tool_use`, the `resumption` field is absent. Each served request is billed, so the loop also needs a limit.